Three controls determine whether Chrome integration is on when a Claude Code CLI session starts. The `--chrome` and `--no-chrome` flags rank highest, and the `claudeInChromeDefaultEnabled` setting ranks lowest. Between them sits the environment variable `CLAUDE_CODE_ENABLE_CFC`, where `1` means on and `0` means off. Turning the integration on from project or local settings through this variable doesn't work, because `1` is ignored there.

```bash
export CLAUDE_CODE_ENABLE_CFC=0
claude --chrome   # the flag wins, so the integration is on
```